While tidying an admin page, a developer at a tile factory is about to revoke what looks like a leftover certificate. It's the only one listed for the link between Claude and the kiln-scheduling tools.

That entry is the basis of trust for an MCP tunnel in Claude Enterprise. When Anthropic opens the TLS session to your proxy, it verifies the proxy's server certificate against the tunnel's certificate authority (CA) certificates, counting only those that aren't revoked or expired. Revoking the CA behind the server certificate removes it from that check. Anthropic also doesn't connect to a tunnel that has no CA certificate.

The private keys of the CA and of the server certificate stay with the factory. Either key, combined with the connect token that authenticates the tunnel client, lets an attacker impersonate the proxy, so both keys need protection.